**Can members share a Claude plugin with a whole user group instead of naming people?**

Yes, on Claude Enterprise plans. Turn on **Share with groups** in **Organization settings > Plugins & skills > Policy** to let members share skills and plugins they made with user groups. It needs **Skill sharing**, the setting for sharing with specific people, turned on as well.

Where **Policy** is its own page in **Organization settings**, the names differ: the group switch is **Members can share plugins with groups**, and the one it depends on is **Members can share plugins with each other**.

Members with custom roles also need two capabilities, **Share skills and plugins with org members** and **Share skills and plugins with groups**, both set in **Organization settings > Roles**.